# Decision guide: where should a Claude Code mod keep a value?

A Claude Code mod has three places to hold data: a module-level variable, `$.state`, and `$.store`. Pick by asking how long the value has to survive.

**Can you lose it without harm?** Use a module-level variable. It lives until the module reloads, which happens, for example, when you edit the module during development. The active tab of a two-tab pane is a typical fit.

**Does a drawing depend on it, and should it outlive a reload?** Use `$.state`. Its values last until the session ends or until the user runs `/clear`, `/resume`, or `/branch`. Any of those three commands ends the value's life, so `$.state` is the wrong home for something that must still be there afterward.

**Will the user look for it next time?** Use `$.store`. Settings and history belong here. A stored value remains until your mod deletes it, or until no session has read or written the store for `cleanupPeriodDays`. One exception applies: in an Anthropic-hosted cloud session, values can be missing sooner than that.

| Example value | Place | What ends it |
| :- | :- | :- |
| Which tab is showing | Module variable | A module reload |
| A count on display in this session | `$.state` | Session end, `/clear`, `/resume`, `/branch` |
| A saved preference | `$.store` | Deletion by the mod, or `cleanupPeriodDays` without use |

If you choose `$.store`, you're working with keys and values that Claude Code saves in a JSON file of your plugin's own, under `~/.claude/plugins/store/`. In JavaScript, inside a hook or callback:

```javascript
await $.store.set('count', 3)
const count = (await $.store.get('count')) ?? 0
```

`set` takes any JSON value. `get` resolves to the value, or to `undefined` when there is none, which the `?? 0` default covers.